`organization_id`, `profile`, `api_key`, `auth_token`, and `base_url` are arguments of the Anthropic Terraform provider that aren't available when `platform = "bedrock"`, the mode for Claude Managed Agents on Amazon Bedrock. Environment variables are also treated differently there. The provider ignores `ANTHROPIC_API_KEY`, `ANTHROPIC_AUTH_TOKEN`, and `ANTHROPIC_BASE_URL`, and it stops if `ANTHROPIC_BEDROCK_BASE_URL` is set.